Marta, a project manager at a publishing house, is scheduling the rollout of Claude in Word over the company's Azure resource. She needs to know whether to book time with the Azure administrator for an approval, and the answer depends on how users will authenticate.

The setup wizard in the `claude-for-msft-365-install` plugin offers two ways for the Claude Office add-in to reach Azure AI Foundry. With key-based auth, which uses `azure_resource_name` and `azure_api_key`, no Azure admin consent is needed, unless the organization also opts into per-user config, meaning settings that differ from one user to another. With the keyless path, where each user signs in with their own Entra identity, admin consent on the Cognitive Services permission is always required. If Marta's team uses the key and gives everyone identical settings, she can leave the approval off her plan. Choosing keyless puts it back on.